Felipe maintains the Google Cloud projects for a university security lab that uses Claude through Google Cloud Agent Platform. The lab was approved for advanced security work, he connected a project, and he considered the job finished.

Linking is only one of three requirements. Turning on Anthropic's Cyber Verification Program (CVP) on Google Cloud Agent Platform means linking the project, turning on the tier, and setting up data sharing. For each project, Felipe does the following:

1. In the Verification Portal, go to Linked accounts and link the project.
2. Go to Programs and turn on the tier.
3. In Model Garden, open the Claude model and accept the Advanced AI Safety Addendum.
4. For each model and location in use, set `dataSharingEnabledProvider` to `ANTHROPIC` with Google's `setPublisherModelConfig` API.